**Q: How can I tell which tools came back when Claude ran a tool search?**

Read the `tool_search_tool_result` block in the Claude Messages API response. It has a `tool_use_id` and a `content` that is either a `tool_search_tool_search_result` or a `tool_search_tool_result_error`. In the search result, `tool_references` is an array of `tool_reference` blocks, and each one gives a `tool_name`:

```json
{
  "type": "tool_search_tool_result",
  "tool_use_id": "...",
  "content": {
    "type": "tool_search_tool_search_result",
    "tool_references": [{"type": "tool_reference", "tool_name": "..."}]
  }
}
```

Collect the `tool_name` values to get your list. Confirm that `content.type` is `tool_search_tool_search_result` first, because the error shape has no `tool_references` field.